String, number and boolean properties in the `requestedSchema` of a Model Context Protocol (MCP) form mode elicitation request each have their own keywords in the 2026-07-28 specification. A string property can use `title`, `description`, `minLength`, `maxLength`, `format` and `default`, with the formats `email`, `uri`, `date` and `date-time`. A number property has `"type": "number"` or `"integer"` and supports `minimum`, `maximum` and `default`. A boolean property has `"type": "boolean"` with `title`, `description` and `default`.

```json
{
  "type": "string",
  "title": "Display Name",
  "description": "Description text",
  "minLength": 3,
  "maxLength": 50,
  "format": "email",
  "default": "user@example.com"
}
```